**Body parameters of Create Federation Rule (Claude API)**

The body of `POST /v1/organizations/federation_rules` in the Claude API requires `issuer_id`, `match`, `name`, `oauth_scope` and `target`. It also needs `workspace_id`, unless `applies_to_all_workspaces` is true. Optional fields are `applies_to_all_workspaces`, `attributes` (not yet supported, so a non-empty value is rejected with 400), `description` (free text, at most 2000 characters) and `token_lifetime_seconds`. A body with only the needed fields looks like this:

```json
{
  "issuer_id": "fdis_01SDCCSbTxrXDpWc1phhtcfK",
  "match": {
    "subject_prefix": "repo:my-org/my-repo:ref:refs/heads/main"
  },
  "name": "prod-deploy-pipeline",
  "oauth_scope": "workspace:developer",
  "target": {
    "service_account_id": "svac_01SDCCSbTxrXDpWc1phhtcfK",
    "type": "service_account"
  },
  "workspace_id": "wrkspc_01AbCdEfGhJkLmNpQrStUvWx"
}
```